**Q: I have an RBAC Role ID and want to know what that role lets someone do. Where in the Claude Platform Organization API do I look?**

Use List RBAC Role Permissions, the last of these three endpoints for RBAC (role-based access control) Roles:

```
GET /v1/organizations/rbac_roles
GET /v1/organizations/rbac_roles/{rbac_role_id}
GET /v1/organizations/rbac_roles/{rbac_role_id}/permissions
```

The path ending in `/permissions` lists the permissions that the RBAC Role grants. Without that suffix, the call is Get RBAC Role, which retrieves the role itself by ID. The shortest path, List RBAC Roles, lists the RBAC Roles in the organization.